An IT procurement manager at a pharmaceutical company receives a request from the research division for Anthropic's life science application. Before opening a vendor review, he wants to know whether it is an isolated product or has relatives that other departments might ask for later.

The application is Claude Science, in beta, and Anthropic's Claude Science product guide places it inside a broader Claude product family. That family includes Claude Chat, Claude Cowork, Claude Code, Claude for Microsoft 365, the Claude Platform, and Claude Managed Agents.

The guide separates the roles: Claude Science is for the digital steps of life science itself, while life sciences organizations use the wider family for the document, regulatory, and enterprise work around the science. The manager can put those six names in his review beside Claude Science, then consult the guide's coverage of which surface to reach for when.